**A few rows in my TRES Finance Asset Fiat Values export say "manual" under Price Source. What does that mean, and what is this report for anyway?**

A Price Source of "manual" means that a user overrode the price, according to the report catalog of the tres-report-advisor skill in the TRES Finance plugin for Claude Code. As for purpose, the catalog gives Asset Fiat Values (`DAILY_ASSET_PRICING`) four uses. It supports pricing verification by comparison against external sources, investigation of fiat value discrepancies, audit evidence of the exact pricing used, and price comparison across platforms.